Yuki's CI job for a Model Context Protocol (MCP) server turned red after she generalized a paging script. The script now appends a page marker to every request, and one line exits with code `1`:

```bash
mcp-inspector --cli node build/index.js --cursor abc --method tools/list
```

The MCP Inspector CLI treats this as a usage error on purpose. Each method-specific flag, such as `--tool-name`, `--uri`, `--cursor`, `--event-name` or `--log-level`, applies only to the methods that take it. Given to any other method, the flag is not silently ignored: the run exits `1` with an error that names the methods the flag belongs to. Here that prevents `tools/list` from returning the first page every time while the script believes it is paging. Yuki removes `--cursor` from this line and keeps it for `resources/directory/read` and `events/poll`.